Before sending long legal-history essays to Claude, Henrik's Rust program guesses their size by dividing the character count by a number he made up. The guess is all he has, and he would rather ask the API how many tokens the input comes to.

The Anthropic Rust SDK has a method for that. Since his program works through the beta namespace, the call is `client.beta().messages().count_tokens(MessageCountTokensParams)`. It sends `POST /v1/messages/count_tokens`, a separate endpoint from the `POST /v1/messages` used to create a message, and awaiting it returns a `BetaMessageTokensCount`. Two details matter when he replaces his division trick. The method takes its own params type, `MessageCountTokensParams`, not `MessageCreateParams`. The result is also the beta type: the non-beta `client.messages().count_tokens` returns `MessageTokensCount`, without the prefix.